**Three kinds of CA, two proxy settings**

An `https://` route in a Claude Enterprise MCP tunnel can use a public certificate authority (CA), a CA that you added to the proxy's image, or some other private CA. The first two are trusted once `upstream.tls.include_system_cas` is `true`. The third must go in a bundle that's mounted in the proxy's container and named by `upstream.tls.ca_file`, alongside whichever CAs the bundle held before. Write the dotted names as nested YAML keys under any `upstream` key you already have, since one set of proxy settings serves all routes.